**Q: Some `claude plugin eval` runs ended on an API error. Where do I see what actually went wrong?**

Each affected run records its own error, and the location depends on how you ran Claude Code's eval command.

- **Without `--json`:** read the end of the run's progress line, after `error:`.
- **Under `--json`:** look in the JSON result at `cases[].arms.with[].error` for runs with your plugin loaded, or `cases[].arms.without[].error` for the no-plugin baseline runs.

Check both arms, since the warning "ended on an API error and scored 0 without grading" counts baseline runs as well. Once you have the error for every affected run, resolve the cause it reports, such as a rate limit or a plan usage limit, and run the suite again.